Enrollment in Centralized Management moves Compliance API enablement for Claude Enterprise from one site to another. For a parent organization that is enrolled, a parent organization owner enables the API on the API keys page of admin.claude.com. For one that is not enrolled, the task belongs to the primary owner, who uses the API settings page in claude.ai at `claude.ai/admin-settings/api-access`.